Priya runs IT for a logistics firm and has just finished connecting the company's Atlassian Cloud site to Claude Tag. Before she tells the operations team to rely on it, she wants proof that it works, and she would rather not learn about a typo in the token from a frustrated dispatcher.

The check for the Claude Tag **Jira & Confluence** connector takes one message. A connector is the saved credential that lets Claude call a service, and it only works where it is switched on, so Priya picks a channel where this one is on. There she starts a new thread and asks Claude to fetch a single item: one Jira issue or one Confluence page, identified by its key or by its URL. She pastes the link to the warehouse onboarding page in Confluence and asks Claude to read it.